# AI Fluency for Scientists (beta): Course Overview

AI Fluency for Scientists is a Claude Academy course, currently in beta. It is a structured program that teaches scientists to approach their work in an AI-fluent way. The course contains 40 lessons, takes about 3 hours, and awards no completion badge.

The intended learners are working life scientists, whether their work is at the bench, computational or clinical. Prior experience with AI is not required. Lessons run from 2 to 7 minutes each, and most of them are hands-on exercises carried out in Claude.

## What learners can do afterward

The course sets three learning goals. Learners find out how to get help analyzing sensitive data without sharing the data itself. They learn to ask for answers that can be checked, with the code, assumptions and sources shown. They also learn to hand off an entire workflow and to test whether the result deserves trust.

## What learners build

Three things come out of the exercises:

- A workspace where Claude already knows the learner's research, so it no longer has to be explained.
- An agent that finds new papers in the learner's field and reports every week.
- A five-task benchmark that shows whether a new model is better at the learner's work.

## How the course is organized

The lessons are grouped into six sections, in this order:

1. Lay the groundwork
2. Give AI the context and goals it needs
3. Build good habits for working with AI
4. Learn to work agentically
5. Find the edge of Claude's evolving capabilities
6. Set benchmarks for the progress that matters to you